`ResourceNotFoundError` is thrown in only one case in the resource-template example of the mcp-builder skill's guide to the Model Context Protocol (MCP) TypeScript SDK v2: an upstream 404. A 401, a 429 or a timeout is rethrown unchanged, because only a 404 shows the resource is missing. A malformed URI variable gets a `ProtocolError` with `ProtocolErrorCode.InvalidParams`. `ApiError` is the example's own class that keeps the HTTP status, and `apiRequest` is its upstream helper.

```typescript
if (!/^U\d+$/.test(String(userId))) {
  throw new ProtocolError(ProtocolErrorCode.InvalidParams, `User IDs look like U123, got "${userId}"`);
}
const user = await apiRequest<unknown>(`users/${userId}`, {}, ctx.mcpReq.signal).catch((error: unknown) => {
  if (error instanceof ApiError && error.status === 404) throw new ResourceNotFoundError(uri.href);
  throw error;
});
```